# The path of one MCP call under a workload authorization grant

Consider an agent in Claude Managed Agents that labels incoming bug reports through an MCP server protected by OAuth. With a workload authorization grant (WAG), the agent reaches that server under its own identity instead of the developer's. The developer never creates, stores, or rotates a token or secret for it. WAG belongs to the agent identity features of Managed Agents, is based on the IETF Workload Authorization Grant draft specification (`draft-carleton-workload-authz-grant`), and is in beta on the Claude API, available by request.

The developer's part happens once. A credential of type `wag` goes into a vault, and the response carries an issuer URL such as `https://identity.anthropic.com/issuers/iss_abcdefghijklmnopqrstuv`. The developer registers that URL with the MCP server's authorization server. The issuer names the organization in every grant, it is the same for all of the organization's `wag` credentials, and it does not open in a browser.

From then on, Anthropic obtains an access token whenever an agent needs one:

1. A session calls the MCP server.
2. Anthropic signs a grant, which is a short-lived JSON Web Token (JWT) identifying both the agent and the organization.
3. Anthropic sends the grant to the MCP server's authorization server and gets an access token back.
4. Anthropic makes the MCP call with that access token.

The agent's identity comes from the grant and not from the credential. A `wag` credential says which server to call and says nothing about who is calling. If a second agent that closes duplicate reports uses the same vault, its grant carries its own agent ID and it receives a separate access token.